Vault-based credential injection is how MCP servers get their credentials in Claude Managed Agents. The injection happens at the session, whereas the MCP server itself is declared on the agent. A vault, the place where those credentials are kept, supports several operations: creating the vault, adding a credential, rotating a credential, OAuth refresh, and archiving.